A small team behind a hardware store's product-advice widget already sends its requests to the Messages API from its own backend. They want Claude to use the stock-lookup tools on a private server, but the Console walkthrough they followed ended in an agent session, and they fear a rewrite. None is forced on them.

MCP tunnels, in research preview on Claude Platform, route traffic to MCP servers in a private network. A Claude Managed Agents session is one way to use a tunneled server, and the Messages API can call the same servers instead. The groundwork is unchanged: the tunnel is created in the Claude Console, an active CA certificate is registered on it, and the tunnel stack runs inside the store's network, dialed in with the tunnel token.